**Finding out why some MCP server tools are missing in Claude Code**

Some of an MCP (Model Context Protocol) server's tools can be absent from Claude Code because the API would reject their input schema, so they are left out. Since Claude Code 2.1.323 (November 12, 2026), the count of such tools and the explanation for dropping them can be seen in one place, the `/mcp` command.

```
/mcp
```